A food truck franchise already downloads the sales charts that Claude produces by running code. Now its Go app also builds onboarding decks with Anthropic's `pptx` Agent Skill, and the developer has begun sketching a separate retrieval routine for them.

The existing routine already covers it. On the Claude API, skills need a code execution tool, and the Anthropic Go SDK retrieves their files exactly like any other code execution file. Take the `FileID` values from the code execution result blocks, then pass each one to `client.Files.Download`.

```go
for _, block := range response.Content {
    switch b := block.AsAny().(type) {
    case anthropic.BashCodeExecutionToolResultBlock:
        if b.Content.Type == "bash_code_execution_result" {
            for _, output := range b.Content.Content {
                fileIDs = append(fileIDs, output.FileID)
            }
        }
    }
}
```

Each id then goes to `client.Files.Download(ctx, id, anthropic.FileDownloadParams{})`, which returns an `*http.Response` whose `Body` holds the deck.